# Decision Guide: Troubleshooting GEO/SRA Acquisition in the Bio-Research Plugin

The nextflow-development skill in the bio-research plugin (GitHub repository anthropics/knowledge-work-plugins) downloads public sequencing data from NCBI GEO/SRA for nf-core pipelines. Three common problems each have their own response.

**No SRA runs turn up for the dataset.** The dataset itself may be the cause, since some GEO entries carry processed data without raw sequencing reads. The `info` command shows the run count:

```bash
python scripts/sra_geo_fetch.py info <GEO_ID>
```

When it reports "Runs: 0", raw data may not be available in SRA for that study.

**The FASTQ download from ENA fails.** ENA is the skill's usual download source, but when it fails the reads may have to be pulled straight from SRA. The fix is to create a conda environment holding SRA tools, then run `prefetch` followed by `fasterq-dump` on the run accession, shown here for SRR6357070:

```bash
conda create -n sra_tools -c bioconda sra-tools
conda run -n sra_tools prefetch SRR6357070
conda run -n sra_tools fasterq-dump SRR6357070 -O ./fastq
```

**The organism has no suggested genome.** The skill suggests reference genomes from a mapping of organisms, such as GRCh38 for Homo sapiens. An organism outside that mapping needs its genome specified by hand. One option is to check which iGenomes are available; the other is to hand nf-core custom reference files through `--fasta` and `--gtf`:

```bash
python scripts/manage_genomes.py list
nextflow run nf-core/rnaseq --fasta /path/to/genome.fa --gtf /path/to/genes.gtf
```